**One request, two entries**

The developer of an invoice-sorting service counts twice as many Claude entries in the trace viewer as calls in the code, and suspects accidental retries.

An identical name is one explanation. A request produces an SDK span, emitted by the Anthropic SDK inside the application, and with API tracing also an API span from the Claude API. The two OpenTelemetry records share a name. Distinguish them by looking at the span kind or at `service.name`.

The other explanation is a second library that also traces the Anthropic SDK. In that case, disable one of the two. To switch off the SDK's own spans for a client in Python:

```python
from anthropic import Anthropic

quiet_client = Anthropic(open_telemetry=False)
```

Setting the environment variable `ANTHROPIC_OPEN_TELEMETRY=false` also turns the SDK's spans off.